A photo-library cleaner deletes files only after the owner agrees, and its code defines agreement as "a new user turn came after Claude's question". One evening Claude asked about removing an album, and the deletion went through although the owner had typed nothing.

The cause lies in how async tools on the Claude Messages API deliver results. A slow call, here a duplicate scan, is answered with `status: "running"`. If Claude then ends its turn, the application sends the finished result in a new `user` message, which can contain only late results. The user didn't write that message, so the application must not count it as approval of a risky call in Claude's next response.

The cleaner should record consent only from the owner's own action, and the delete function should refuse until that record exists, whatever role the latest message has.